**Windows machine behind a proxy: two questions**

*I use Claude Code on Windows with a proxy configured. Can certain hosts skip the proxy? Unrelated: what's the key for pasting a screenshot from my clipboard?*

One release answered both: Claude Code 1.0.93, dated August 26, 2025. For the proxy, it added support for the `NO_PROXY` environment variable, which bypassed the proxy for the hostnames and IPs that you specify. Either kind of entry was accepted, a hostname or an IP address. For the screenshot, it added the alt + v shortcut on Windows for pasting images from the clipboard. The alt + v shortcut was listed as a Windows addition, while the `NO_PROXY` support carried no platform label.